**I can list Claude Tag bundles, but creating one fails with `api_key_scope_missing`**

*First time using this API. My key works fine for reading our bundles, so I know it's valid. Why can't it create one?*

Your key is missing the scope that this particular request needs. Scopes are the permissions given to a key, and the Claude Tag API (beta, Claude Enterprise plans) splits them by HTTP method. `GET` requests require `read:claude_tag`, while `POST` and `DELETE` requests require `write:claude_tag`. Creating a bundle is a `POST`, so use a key that has the write scope.

Only your organization's primary owner can create the key, in **Organization settings > API** on claude.ai. Limit who holds a key with `write:claude_tag`, because it can change credentials and network access that people added in claude.ai.